The Plugins API's "Get a version" operation is `GET /v1/organizations/plugins/{plugin_id}/versions/{version}`. It returns a single plugin version, which is an immutable snapshot of a plugin's files from one upload. The `{version}` segment takes either a version ID (prefix `pluginver_`) or the literal `latest`. With `latest`, the response is the version named by the plugin's `latest_version_id` at the moment the request is made. Calls need an Enterprise Admin API key with the `read:plugins` scope. The Plugins API serves Claude Enterprise organizations only; Claude Console organizations and organizations with HIPAA readiness enabled cannot use it.